**TypeScript rules in the sample `backend-conventions` skill?**

There are three, all on one line of the `SKILL.md` file in the `coding-agent` example of anthropics/terraform-provider-anthropic:

```
- TypeScript: strict mode, no default exports, zod at every trust boundary.
```

An agent following the skill is told to write its TypeScript in strict mode, to avoid default exports, and to use zod at each trust boundary in the code. These are the sample's house rules for a backend monorepo, and the skill's description says to apply them to every change and review. They therefore cover code that the agent reviews as well as code that it writes.